**My loop treats `workflow_run.error` as terminal and then logs "unknown run" a moment later. What am I receiving?**

That later event is most likely `workflow_run.status_ended`, the real end of the run. In Claude Managed Agents (beta), a dynamic workflow run that ends with `result.type: "error"` reports its error two times. `workflow_run.error` comes first, and `workflow_run.status_ended` follows with the same error inside `result.error`. Your loop removed the run after the first report, so the second one had nothing to match.

Keep tracking the `workflow_run_id` until `status_ended` arrives, since it is always the run's last status event, and record the failure once. An error event with a `null` `workflow_run_id` is different: no run was created, so there is nothing to keep tracking.